A Claude Code session becomes tied to a pull request in two situations, and that tie is what lets `claude --from-pr 1234` (run with your own PR number) find it afterwards. One situation is Claude doing work on an existing PR. The other is Claude creating the PR itself, in which case the link comes from its use of `gh pr create` or `glab mr create`.